**Q: I force-enabled a plugin in managed settings, so I figured it was exempt from everything. It's still disabled in my Claude Code terminal session. It uses a `command` source, if that matters.**

It matters. With `allowManagedHooksOnly` set to `true`, Claude Code disables plugins that have a `command` source in terminal sessions, and force-enabling them through managed `enabledPlugins` doesn't exempt them. To let them load, set `disableCommandPluginSources` to `false` explicitly. Leaving the key unset is not enough.

```json
{
  "allowManagedHooksOnly": true,
  "disableCommandPluginSources": false
}
```

Be aware that the explicit `false` also lifts the block that `allowManagedHooksOnly` places on marketplace `headersHelper` commands in Claude Code v2.1.238 or later.